**Q: I created an OAuth credential for my MCP server without any token refresh. My understanding is that adding refresh support later means Terraform rebuilds the whole credential. Is that correct?**

Yes. In the `anthropic_beta_vault_credential` resource of the Anthropic Terraform provider, the optional `auth.mcp_oauth.refresh` block holds the refresh token configuration for a credential that supports token refresh. That block cannot be added or removed in place. Configuring it on an existing credential destroys and re-creates the resource, and removing it from a credential that already has it triggers the same replacement.